"Ask for related outputs together" is a prompting technique for Claude Cowork. In an offer workflow it means naming the candidate email, the filled offer, and the offer-call deck in a single prompt. The three artifacts then agree on title, numbers, and start date, because they were written together.